Replaying every client event from an earlier Claude Managed Agents session into a new session's create request fails if the earlier run involved tools or an interruption. A brand-new session has had no agent turn, which rules out the tool-result kinds `user.tool_confirmation`, `user.tool_result` and `user.custom_tool_result`. It also has no turn to stop, which rules out `user.interrupt`. Any one of these four types inside `initial_events` gets the entire request rejected, with no session created.